On Friday afternoon, an office manager at a catering firm has several agreements out for signature. One client has gone quiet, another has called off the event, and a third says she finished signing this morning. The manager wants to sort out all three without switching tools.

She can do it from Claude with the RIA Sign plugin, which handles electronic signing via WhatsApp. RIA Sign tracks documents sent for signature as envelopes, and from Claude a user can track envelope status, send reminders, cancel envelopes, and download the signed PDF. So the quiet client gets a reminder, the envelope for the cancelled event gets cancelled, and the finished agreement gets downloaded as a signed PDF. The plugin also lists the user's contacts, templates, and usage, which the manager can review in the same conversation.